`refusing to apply` is a message that `ant apply` prints in the claude-quickstarts self-hosted sandbox demos when a Managed Agents resource was changed or archived in the Console. The `CLAUDE.md` runbook tells Claude to show the user the reason the command printed before reaching for `--force`. In the ordinary case, re-running `ant apply` after editing one of the demo's files updates the same resources in place, as a new agent version.